**GitHub organization missing from Claude's source control settings**

While tracking down why Claude Tag can't find a repository, an admin may open `claude.ai/admin-settings/source-control` and see no row at all for the GitHub organization that owns it. The fix is to install the GitHub App. Look next to the **GitHub** heading for the button that does this. It is labeled **Connect** as long as no GitHub account has been connected, and **Add organization** after one has.